**Multi-step work on newer models needs no todo list**

A developer running a long, multi-step job through the Claude Agent SDK on a model newer than Claude Opus 4.7, Claude Sonnet 4.6 and Claude Haiku 4.5 doesn't have to enable anything for Claude to work through it. These newer models keep track of the steps without writing a todo list. The reason to change the setup lies in the application: if it logs task activity or shows its own progress view, it needs tool calls to read. That is the case for opting in to the task-tracking tools, such as `TaskCreate` and `TaskUpdate`.